# Three Workspace Bindings for Anthropic Federation Rules, Compared

An Anthropic federation rule exchanges an external OIDC identity for an OAuth access token: it evaluates its match conditions and mints the token for its resolved target. Each token is scoped to one workspace in which the rule is enabled. The reference for the Anthropic Terraform provider's `anthropic_federation_rule` data source (public beta) describes three ways in which a rule is tied to workspaces.

| Binding | Where the rule is enabled | Must the target service account be a workspace member? |
|---|---|---|
| `workspace_ids` | The workspaces whose tagged IDs are in the list | Yes |
| `applies_to_all_workspaces` set to true | Every workspace in the organization, including those created after the rule | Yes |
| Legacy `workspace_id` only | Through the legacy binding that older rules carry | Not enforced |

The membership requirement concerns the workspace that the token is scoped to. A service account is implicitly a member of the default workspace, so it meets the requirement there.

The first two bindings can appear together on one rule, and in that case the boolean decides. While `applies_to_all_workspaces` is true, `workspace_ids` is ignored at exchange time, although the list may still have entries. A short list on such a rule therefore does not limit where the rule works.

An empty list also needs care. `workspace_ids`, which is read-only in the data source, may be empty for older rules that carry only the legacy `workspace_id` binding.

Being enabled in many workspaces does not widen a token. A rule enabled for several workspaces still mints a token for just one of them, and the caller chooses which one when making the exchange.